**After updating Claude Code, `--teleport` stopped telling me to contact my admin and now talks about my API key. When does that wording show up?**

You're describing this form of the cloud-session policy denial:

```text
Cloud sessions are disabled by your organization's policy. This session is using ANTHROPIC_API_KEY, so Claude Code checked the policy for the organization that key belongs to. Cloud sessions use your claude.ai login.
```

It appears when you start, resume, or message a cloud session from your shell, for example with `--cloud` or `--teleport`, and the policy checked came from the organization that issued the credential your session is using. Before v2.1.296, Claude Code printed the form ending in `Contact your organization admin to enable them.` for this case too, which explains the change you noticed.